Before writing any application code, a startup founder wants to check from her terminal that she can see her organization's Workspaces. She has an API key in the environment variable `ANTHROPIC_API_KEY` and nothing else set up.

A single curl call to the Claude API's List Workspaces endpoint is enough:

```bash
curl https://api.anthropic.com/v1/organizations/workspaces \
    -H 'anthropic-version: 2026-10-21' \
    -H "Authorization: Bearer $ANTHROPIC_API_KEY"
```

The request is a GET to `/v1/organizations/workspaces` on `api.anthropic.com`. The key travels as a bearer token in the `Authorization` header. The `anthropic-version` header is set to `2026-10-21` here, and for this endpoint it is an optional string. A successful call returns status 200 with the Workspaces in a `data` array. Because she passed no query parameters, the page holds up to 20 items and omits archived Workspaces and the organization's default Workspace.